The comps-analysis skill in Anthropic's anthropics/financial-services repository tells Claude to adapt a comparable company analysis along four lines. On industry context, big tech mega-caps need different metrics than emerging SaaS startups. On sector needs, relevant metrics should be added early, for example cloud ARR, enterprise customers or developer ecosystem for tech. On company familiarity, well-known companies may need less background and more focus on delta analysis. On decision type, M&A requires a different emphasis than ongoing portfolio monitoring.